The instinct of the technician at a print shop is to delete the broken container right away and try again. She maintains the MCP tunnel that lets a Claude Enterprise assistant check job queues, and her Docker Compose credential swap has stalled.

That container is the second tunnel client, started briefly so that it can read the new connect token while the old client continues serving. The shell variable `$NEW` holds its ID. Recovery has a set order: read why it failed, and remove it afterwards. Both commands go in the same shell that ran the switch.

```bash
docker logs "$NEW"
docker rm -f "$NEW"
```

The cause matters for what follows. If she can't correct it immediately, she stores the old token in `data/connect-token` again, since the old client reads the stored token if it restarts. With the cause corrected, she begins again at **Store the new token**.